Lena reviews protocol drafts for her company. Her agents have overwritten each other's edits and served stale copies, and a missing item yields only the generic `-32602` (Invalid Params). She wants a checklist for judging whether upcoming standards work is complete.

The success criteria of the Model Context Protocol (MCP) Filesystems Working Group supply one. The group's accepted work on MCP Resources must:

- record the group's conclusion on `seek`, whose support in the protocol is under investigation
- define an optimistic concurrency control mechanism, so two writers avoid a lost update
- define a set of typed errors
- specify the interaction with `notifications/resources/updated`, the time-to-live field `ttlMs`, the cache scope field `cacheScope` and the `lastModified` annotation

For `seek`, the requirement is a recorded conclusion, which is not a promise that the operation will be supported.